`call.parse_input()` reads a tool call's input as a Rust type in the Anthropic Rust SDK (beta). It is used inside a loop that continues while `stop_reason` is `StopReason::ToolUse`. Each pass walks `reply.tool_uses()`, builds an answer with `call.result(...)`, appends the reply and the results to `params`, and calls the Claude API again. `GetWeather` is the struct that defines the tool's input.

```rust
while reply.stop_reason == Some(StopReason::ToolUse) {
    let results = reply
        .tool_uses()
        .map(|call| {
            let GetWeather { city } = call.parse_input()?;
            Ok(call.result(format!("It's sunny in {city}")))
        })
        .collect::<anthropic::Result<Vec<_>>>()?;
    params = params
        .add_message(reply)
        .add_message(MessageParam::user(results));
    reply = client.messages().create(&params).await?;
}
```